The MLflow Skills plugin connects Claude Code to MLflow's open-source observability and evaluation platform. Its Claude marketplace listing names four things that a user can do to an AI agent directly from Claude Code with the plugin: instrument it, trace it, evaluate it and improve it. There is a version condition, as the plugin requires MLflow 3.8+.